**Q: Steps, please: how do I allow only our Claude Console organization's API keys in Claude Code cloud sessions?**

Use your plan's **Capabilities** page, if it shows the **Trusted organizations for sandboxes** list. On Team and Enterprise, an Owner makes the change.

1. Add your Console organization to **Trusted organizations for sandboxes**.
2. If **Allow API keys and sign-ins from any organization** is on, turn it off and wait about 15 minutes.
3. Start a new session to apply the list.

Sessions that start or resume before those 15 minutes pass can keep using unlisted organizations' keys until they stop. Add only organizations you trust, since malicious code in a sandbox could send data to them.